A climbing gym's manager has heard the same request for months: members want something they can install on their phones from the usual app stores, and about half carry iPhones while the rest use Android. She assumes that a tool which builds web apps would stop at the browser.

The Floot plugin for Claude goes further, by its own account. Floot's Claude marketplace listing says that Claude writes the code in a Floot project and puts it online as a web app, and adds: "It can also ship it as an iOS and Android app to the App Store and Google Play." The app she describes to Claude can therefore reach both groups of members, with the iOS version going to the App Store and the Android version going to Google Play.